**Q: I'm new to this area. My understanding is that Basecamp Research pitches EDEN-Immunogenicity as a time saver for choosing vaccine targets. Have I got that right?**

That is correct. Basecamp Research claims that EDEN-Immunogenicity "Reduces weeks of empirical target selection to a single workflow." EDEN-Immunogenicity is the vaccine target prioritisation capability that the EDEN by Basecamp Research connector makes available to Claude. It works by predicting the probability that a protein-coding antigen will trigger an immune response, using embeddings from EDEN, the company's biological foundation model. The weeks-to-one-workflow comparison is Basecamp Research's own claim from its Claude marketplace listing, and the connector it describes is for research use only.